**I thought `acceptEdits` mode auto-approved moving files, but `mv` commands are now hitting my `canUseTool` callback. Did I misconfigure something?**

Your expectation matches older versions. Claude Agent SDK for TypeScript 0.3.340 changed the `acceptEdits` permission mode so that it no longer covers `mv`. An `mv` command now goes to `canUseTool` unless a rule allows it.

You have two ways to handle it. You can decide on each `mv` inside your `canUseTool` callback, or you can add a rule that allows the command, such as:

```
Bash(mv *)
```

With a rule like that allowing it, `mv` does not go to `canUseTool` in `acceptEdits` mode.